**I assumed "Discernment" in Claude Academy's teacher course was just a fancy word for giving the AI's output a final thumbs up or down. Is that right?**

It covers more than that. In the Description-Discernment loop taught in Claude Academy's "AI Fluency for K-12 Educators" course, Discernment means judging what the model returned and then feeding that judgment forward. You look at three things in the response: its quality, its relevance and its bias.

The feeding-forward part is what a thumbs up or down misses. Your judgment is meant to make the next prompt sharper. If a draft worksheet drifts away from your lesson, you use that observation in your next round of Description, the step where you tell the model clearly and specifically what you want.